An HTTP `GET` request sent to the Claude API path shown below fetches one organization invite by its ID.

```
GET /v1/organizations/invites/{invite_id}
```

The path runs from `/v1/organizations` through `invites` and ends with the ID of the invite that the caller wants, written in place of `{invite_id}`. This combination of method and path is the Get Invite endpoint, which responds with an `OrganizationInvite` object.